Match recaps for a fantasy sports site are written with the Claude API, and the owner wants them faster without getting sloppier. His developer proposes accepting any setup whose average eval score looks high enough and skipping the ones that seem risky.

A measured latency search, which weighs many latency changes on an eval, treats both points differently. The quality bar is written down with its number, and it is either the bar the user chose or the default. The test for clearing it is also fixed in advance: for example, the lower end of the interval over tasks is at or above the bar, which is stricter than an average that merely looks fine.

The bar decides what is kept and never what is tested, so a risky-looking setup isn't left out on account of the bar.